Grace owns a bakery and has just added a website tool to Claude. The chat box is empty and she is unsure how to begin, or whether she needs special commands.

Ordinary sentences are enough. WeInc's listing for its Copy Any Design plugin, which turns a website a user likes into the user's own, offers five example requests to put to Claude:

- "Copy this website's design for my bakery"
- "Screenshot to website"
- "Make it closer to the original"
- "Use my own photos"
- "Rebuild my website on WeInc"

Grace could share a link to a public page along with the first request, or share a screenshot along with the second. Once a preview link has come back in the chat, the third and fourth requests let her adjust the result. The last is for someone who already has a site.